**Staying in region, or going global, with Claude Code on Bedrock**

In the EU, Japan and Australia, Amazon Bedrock users of Claude Code 2.1.354 remained on an older Opus and Sonnet, and they do so while no 5.6 profile exists for those regions. Naming a full model ID can change where requests go: `claude-opus-5-6`, for example, may be sent to the `global.` profile when the region lacks one. To stay in the region, that ID is mapped to a regional profile in `modelOverrides`. Users who want every model on global profiles set `ANTHROPIC_BEDROCK_REGION_PREFIX=global`.